`scope` is a read-only string on each environment returned by the `anthropic_beta_environments` data source in the Anthropic Terraform provider. It gives the environment's visibility and has two available values. The value "organization" means the environment is visible to all accounts. The value "account" means it is visible only to the owning account.